A junior lawyer reading an AI-assisted review notices that some clauses come with proposed replacement wording and others have none, and he wonders whether something was left out.

That pattern matches the design of the `/review-contract` skill in Anthropic's Legal Productivity Plugin. Its Clause-by-Clause Analysis repeats this template for each major clause:

```
### [Clause Category] -- [GREEN/YELLOW/RED]
**Contract says**: [summary of the provision]
**Playbook position**: [your standard]
**Deviation**: [description of gap]
**Business impact**: [what this means practically]
**Redline suggestion**: [specific language, if YELLOW or RED]
```

Each category carries a color label and covers the provision, the playbook position (the organization's standard), the gap between them and the practical effect. A redline, meaning specific alternative language, appears only for YELLOW clauses (negotiate) and RED clauses (escalate). A GREEN clause without one is complete.